**`claude_chat_ids` and `message_ids`**

`claude_chat_ids` and `message_ids` are fields in the response of the Claude Compliance API's Get file metadata endpoint, `GET /v1/compliance/apps/chats/files/{claude_file_id}`. The first lists the chats that the file is attached to, and the second lists the IDs of the chat messages it is attached to. Each is an array of strings, since several messages, including messages in different chats, can reference one file.

```json
{
  "message_ids": ["claude_chat_msg_abc123"],
  "claude_chat_ids": ["claude_chat_def456"]
}
```